**Claude for Financial Advisors**

Claude for Financial Advisors is a plugin for Claude that Anthropic announced as available in its claude.com changelog. The plugin bundles two kinds of components. One is a set of advisor skills, covering work such as meeting prep and compliance review. The other is a group of new connectors to portfolio platforms, CRMs (customer relationship management systems) and planning tools. Anthropic filed the announcement under the Plugins feature and the Finance department.